`supplier-quote-request`, the Claude for Manufacturing skill that assembles supplier RFQ packages, relies on a standard quality clause set from the plugin's `onboarding` skill and on the plant's own RFQ template. Without the clause set, it lists the clauses found on the current part record and flags the whole set as unverified; it does not assemble a plausible list from what plants usually require. Without the template, it uses a neutral package structure covering every section and flags that the controlled template was unavailable.